**Noob question: on Claude Platform, is a "service account" the same thing as a "service account key"?**

They're related, but one is an identity and the other is a credential. The service account is a non-human identity, and its ID begins with `svac_`. A service account key is a credential that acts as that identity. Workload Identity Federation tokens act as a service account too, so both kinds of credential lead back to an `svac_...` identity.

To create or manage service accounts through the Admin API, you need an access token with the `org:admin` scope, sent in the `authorization: Bearer` header. Those endpoints accept no other credential, which rules out a Console Admin API key (`sk-ant-admin...`). A user must have the admin role to obtain such a token.